**A conversation with the cluster's network engineer**

Priya owns network policy on a Kubernetes cluster. Tomas is about to install the egress gateway of self-hosted Claude Managed Agents, the `cma-egress` proxy that carries sandbox traffic to the internet.

**Priya:** My policy restricts port 8400, the server's API. Does it survive?

**Tomas:** Not by default. Upgrading the server chart adds a policy over the servers' pods that lets any source reach 8400. A connection passes if any one policy admits it, so yours stops having an effect.

**Priya:** I want to keep mine.

**Tomas:** Then I add `egressGateway.ownAPIPortPolicy: true` to `cma-server-values.yaml`. On 8400 you must allow our clients or load balancer, the sandboxes and dispatcher in the `cma` namespace, and the pods labeled `anthropic.com/role: environment` in `cma-server`.

**Priya:** And Prometheus?

**Tomas:** The chart's policy shuts 9464, the metrics port. Ordinarily I'd set `server.telemetry.prometheus.scraper.namespace` to the namespace Prometheus runs in. With your choice I skip that, and you allow the scraper on 9464 yourself.

**Priya:** Anything about DNS?

**Tomas:** Two things. Node-level DNS must be off on sandbox nodes, because sandboxes that reach it fail their startup checks. Your policies that allow cluster DNS must exclude sandboxes. On Azure Kubernetes Service we'd also have to meet the AKS requirements for `gateway` mode.

**Priya:** Argo CD syncs that deployment automatically.

**Tomas:** Please switch that off now, or it may undo my changes and restart what I stop. It stays off until everything is running and Argo CD's source matches the deployment. I'll start from the top directory of the installed release's archive, on a machine with OpenSSL 3.0 or later:

```bash
docker buildx build --platform "$PLATFORM" -f kubernetes/egress/Dockerfile -t "$REGISTRY/cma-egress:$TAG" --push .
```